**Making a question comparable to stored chunks**

The vector database holds a report's chunks as embeddings, meaning numerical vectors, so an incoming question is converted to that format to allow a comparison. Claude Academy's "Claude with Amazon Bedrock" course treats this conversion as the fourth step of its Retrieval-Augmented Generation (RAG) flow. Its Python example passes a question about the software engineering department to `generate_embedding` and keeps the vector as `user_embedding`:

```python
user_embedding = generate_embedding("What did the software engineering dept do last year?")
```